**Our dashboard counts every HTTP 200 from the Claude API as an answered prompt. Any hole in that?**

There is one: refusals arrive with a 200 status. In the Claude Messages API, the stop reason `refusal` means that Claude declined to generate a response, and safety classifiers return it as a normal HTTP 200 response rather than as an error. The status code alone can't separate a declined request from an answered one, so read the `stop_reason` field. With the Anthropic Python SDK:

```python
response = client.messages.create(
    model="claude-opus-5-6",
    max_tokens=1024,
    messages=[{"role": "user", "content": "[Unsafe request]"}],
)

if response.stop_reason == "refusal":
    print("Claude was unable to process this request")
```

From that branch, you can read `stop_details`, consider rephrasing the request, or retry on a fallback model.